**We route traffic across Opus, Sonnet and Haiku. I need the exact model IDs that accept the text editor tool so I can build an allowlist.**

All three families have models that support Claude's text editor tool. The IDs are grouped below.

Opus: `claude-opus-5-6`, `claude-opus-5-5`, `claude-opus-5`, `claude-opus-4-8`, `claude-opus-4-7`, `claude-opus-4-6` and `claude-opus-4-5-20251101`.

Sonnet: `claude-sonnet-5-6`, `claude-sonnet-5-5`, `claude-sonnet-5` and `claude-sonnet-4-6`.

Haiku: `claude-haiku-5-5` and `claude-haiku-4-5-20251001`.

That makes thirteen entries: seven Opus, four Sonnet and two Haiku. Copy the strings exactly, because two of them carry a date suffix, namely `claude-opus-4-5-20251101` and `claude-haiku-4-5-20251001`. Several Fable and Mythos models support the tool too, should your router include those families later.